A `SessionThread` in Claude Managed Agents (beta) represents one agent's thread inside a session and has these fields:

- `id`
- `status`: `running`, `idle`, `rescheduling` or `terminated`
- `agent`: the thread's agent information
- `parent_thread_id`: null for the primary thread
- `workflow_run_id`: null except on the threads of a dynamic workflow run
- `archived_at`
- `stats` and `usage`, both optional

The primary thread, which is the session-level event stream, is included in the list of a session's threads.